**Is there a way around the message saying our organization already has 20 domain names? It shows up where the DNS record should be, and I need to get this Linked billing app submitted.**

You can't continue past it until the underlying issue is resolved. Normally the **Prove your domain** dialog box in the Claude Console gives you a TXT record to add to your DNS, which shows that you control the app's domain. Sometimes it displays a message in place of that record, and the 20 domain names notice is one example. Contact Anthropic support for help with it. The same applies to any other message that replaces the record for a Linked billing app, a feature of the Claude Platform OAuth beta.